# Glossary: Five Terms Around the Web Fetch Tool on Claude Platform

**Server tool.** A tool that the API executes during a request. Web fetch, which reads webpages and PDFs for Claude, is one, so results are inserted into the conversation with no `tool_result` from the developer. A fetch is deferred only when it shares a group of parallel calls with a client tool. The API then responds with `stop_reason: "tool_use"` and runs the fetch after the client `tool_result` blocks come back.

**Tool version.** The dated identifier given as the tool's `type`. Basic fetching is `web_fetch_20250910`. `web_fetch_20260209` offers dynamic filtering only, and `web_fetch_20260309` pairs it with cache bypass. The newest, `web_fetch_20260318`, supports dynamic filtering and brings response inclusion control for agentic workflows.

**Dynamic filtering.** A step in which Claude writes and runs code over fetched content, retaining what is relevant and discarding the remainder before anything reaches the context window. Token consumption falls while response quality is maintained. Claude 4.6 and later models and Claude Mythos Preview can use it.

**Zero Data Retention (ZDR).** Web fetch is eligible, with restrictions for Covered Models. Because they use dynamic filtering, versions from `web_fetch_20260209` onward are by default ineligible for Legacy ZDR and EFS ZDR. Adding `"allowed_callers": ["direct"]` to the tool disables the filtering. Fetched content is returned in the API response. Website publishers follow their own policies and might keep request data such as fetched URLs and request metadata.

**Browser use tool.** The alternative for JavaScript-rendered sites, which web fetch does not currently support, and for pages that require clicking or form filling. It is a client tool: the application drives a real browser and hands Claude page text or screenshots as tool results.